**Tank readings and a ticket tracker for a brewery**

A craft brewery wants its agent to check fermentation temperatures, which only the brewery's own backend can read, and to open maintenance tickets in a tracker that already exposes an MCP server.

Claude Managed Agents (beta) treats these two needs differently. The temperature check fits a custom, user-defined tool. Claude emits a structured request, the brewery's application runs the operation, and the application returns the result so Claude can carry on with the task. A Python `tools` entry for it looks like this:

```python
{
    "type": "custom",
    "name": "get_tank_temperature",
    "description": "Get the current temperature of a fermentation tank",
    "input_schema": {
        "type": "object",
        "properties": {
            "tank": {"type": "string", "description": "Tank name"},
        },
        "required": ["tank"],
    },
}
```

The tracker's tools come from an MCP server, so the brewery gives them to the agent through the MCP connector instead of rewriting them as custom tools.